A developer at a shoe retailer has been told to build the returns part of a customer assistant as its own separate helper. While listing what the helper must see, he finds that returns reach into data owned by other parts of the assistant.

Anthropic's guide to commerce agents (September 2, 2026) uses this very example to show that commerce domains rarely separate cleanly. A returns flow might need the order history, the current cart and the product catalog.

A design with one subagent per domain then has two options, according to the guide. It either duplicates that access everywhere or hands off in the middle of a task. The guide counts this among its reasons to prefer agent skills, whose instructions load into the main agent that already holds the entire conversation history.